# Design Note: What Survives When an Artifact Key Is Turned Off

An administrator of Claude Desktop on 3P (third-party mode) may need to switch off an artifact feature for a while. The boolean managed-configuration keys below remove access or creation without themselves deleting content, but each leaves users with something different.

**`artifactsDesignEnabled` and `artifactsSlidesEnabled`** (since version 4.16336.0) are the mildest. They govern the making of new designs and new slide decks while Artifacts is on. With either off, users keep opening and changing their existing designs or decks.

**`artifactsEnabled`** goes further. Off or unset, it makes the designs and slide decks already on a device impossible to open. They are not deleted. Live artifacts, meaning interactive pages, are outside its reach on a device and answer to `liveArtifactsEnabled`.

**`artifactsDesignSystemsEnabled`** (since version 19.9903.0) concerns design systems, the captured colors, fonts, and components that Claude applies to new decks and designs. Turned off, it prevents users from adding or picking one, and neither the organization's default nor a personal one applies. Nothing is deleted, and a conversation that already uses a design system keeps it. Leaving the key unset is a different state, in which plugins listed in `artifactsDesignSystemPlugins` remain available.

**`liveArtifactsEnabled`** (since version 18.57950.0) needs the most care. Switching it off deletes no live artifact. The pages stop opening, which also ends their use of connectors and their requests to Claude, and users are left with a saved preview, if any. Looking at that preview does not count as use. As a result, `chatSessionRetentionDays` can still delete live artifacts that were made in chats while the feature is off.